After an upgrade, a backend developer's shell alias no longer opens Claude Code. The alias defines a custom reviewer subagent on the command line through `--agents`, and it had launched without complaint for months. Now `claude` exits with code 1 and shows:

```text
Error: Invalid --agents configuration:
<what failed>
```

The value given to `--agents` is invalid, and the lines after the first describe what failed. The mistake may be an old one: before v2.1.242, Claude Code started the session anyway.

He fixes each problem in the message and runs the command again. The check has exceptions. Claude Code ignores `--agents` under `--safe-mode` or `CLAUDE_CODE_SAFE_MODE`, and it does not check an inline JSON value with `--resume` or `--continue`.